# Runbook: upgrading axt-verify with a way back

`axt-verify` is Anthropic's Go verifier for the Access Transparency transparency log (beta) on Claude Platform. Its `--state` file holds the last checkpoint (the log's signed commitment) and the progress that the next run builds on. Use these steps when a release adds a leaf version, meaning a new format for log entries.

**Note the current release and copy the state.** Make the copy before the newer release runs even once.

```bash
axt-verify version
cp /var/lib/axt-verify/25f6429a-3293-49bf-afed-cb312911554b.state \
   /var/lib/axt-verify/25f6429a-3293-49bf-afed-cb312911554b.state.before-upgrade
```

**Install and run.** The install line is the original one and needs Go 1.27 or newer. The organization, state path and schedule all stay the same.

```bash
go install github.com/anthropics/axt-verify/cmd/axt-verify@latest

export ANTHROPIC_COMPLIANCE_ACCESS_KEY="<your Compliance Access Key>"
axt-verify --org 25f6429a-3293-49bf-afed-cb312911554b \
  --state /var/lib/axt-verify/25f6429a-3293-49bf-afed-cb312911554b.state \
  run
```

**Expected result.** While your log still writes the older version, verification proceeds as before, because the new release rebuilds earlier versions too.

**Rolling back.** Point the earlier release at the `.before-upgrade` copy. Never pass it the file the newer release saved, or it will flag every event that was waiting for a checkpoint as a verification failure.

**What a clean run covers.** A `run` starts reading 7 days (by `created_at`) before the newest event that the previous run read. Re-reading only recent events re-checks only those events. Older ones are re-checked by verifying again the event copies you kept from earlier runs.